**How `desktopHome` reads unset and unrecognized values**

`desktopHome`, the Claude Desktop on 3P (third-party deployments) key that controls Unified Claude (chats and tasks in one view), has two valid values, `standard` and `off`. Left unset, it is read as `standard`, so Unified Claude is on. Any non-empty value that the app does not recognize is read as `off`. Capitalization matters: `Standard` with a capital S is unrecognized and therefore turns Unified Claude off.